**Controlling cost when users can submit input of any size**

Some Claude API applications place no limit on what users paste or upload, so the input portion of the bill is set by whatever arrives. Such a workload needs a checkpoint at intake that looks at size before the content goes further. The tool for building that checkpoint is token counting, used as a gate on ingestion.